Before a quarterly review, a sales engineer named Deshawn needed to reconstruct what a customer had asked for over several months. The details were scattered across a long email chain, a spreadsheet someone had attached, and a recorded call he barely remembered.

The Spark plugin for Claude, listed in the Claude marketplace, covers this kind of lookup. Its reading and search features let Claude browse and search emails, list folders, read full threads including message bodies and attachments, look up contacts, and review meeting transcripts. Deshawn can ask Claude to search for the customer's messages, read the whole thread along with the attached spreadsheet, find the contact details of the person who sent it, and go through the transcript of the call, all through his Spark accounts on macOS or Windows.